Two founders are building scheduling software for dental offices. Each office needs its own separate space, and a practice manager should be able to do more than a receptionist. They plan to let customers in gradually before launch and to charge them afterward.

Their list of needs matches what the Clerk plugin describes in its Claude marketplace listing. The listing says that developers can use it to build multi-tenant B2B apps with organizations and role-based access, configure waitlists and early access flows, and implement billing. A multi-tenant B2B app is one product that serves many business customers. Here each dental office would be an organization, and role-based access would tie permissions to a job such as manager or receptionist. Waitlists and early access flows fit the gradual launch, and billing covers charging customers. The founders can add the Clerk plugin with "Add to Claude" at claude.com/marketplace/plugins/clerk.